A product manager at a publishing startup is reviewing a feature that asks Claude many separate questions about the same manuscript. Every question resends the entire book, so responses feel slow and the bill keeps climbing. Marcus wants a rough idea of how much could be saved before he assigns engineering time.

The feature to evaluate is prompt caching in the Claude API, which stores prompt context so that later requests reuse it. The Claude Cookbook tutorial on prompt caching, published August 14, 2024, stated that fully leveraging caching can cut latency by more than 2x and costs by up to 90%, with significant savings on repetitive tasks over detailed content such as a book. The 90% figure is an upper bound. Engineers enable it by adding `"cache_control": {"type": "ephemeral"}` to the manuscript's content block. Benefits begin on the second call, because the first one creates the cache.